**Checking an upcoming MCP SDK version against the draft specification**

Comparing how an upcoming SDK version behaves with what the draft specification says is a task open to Model Context Protocol (MCP) contributors who are not submitting code or docs. The version under test is a release candidate of an MCP SDK, and the yardstick is the draft of the specification. The project includes this activity, testing SDK release candidates, in its list of other ways to help.